Deltas in Claude Managed Agents (beta), the `event_delta` events that preview response text, have one recipient: the stream connection that opted in with `event_deltas[]`, for as long as it stays open. A connection opened after a model request started receives no deltas for that in-flight event. Delivery to only the opted-in, open connection holds for the session-level stream, `GET /v1/sessions/{session_id}/events/stream`, and equally for each session thread stream, `GET /v1/sessions/{session_id}/threads/{thread_id}/stream`.